After converting every tool in a restaurant ordering bot to reply "started" first and deliver the answer afterwards, a developer notices more API requests per conversation. The menu lookup and the delivery fee calculation each finish in about two seconds.

The pattern in use is async tools on the Claude Messages API: a `tool_result` with `status: "running"` goes out at once, and a second `tool_result` for the same call follows. It is meant for custom tools that take minutes. Delivering a result later usually costs one more request and one more response, so a tool that returns in seconds is simpler with an ordinary result.

The fix is to let those quick tools finish and answer each call once, with no `status: "running"`:

```json
{ "type": "tool_result", "tool_use_id": "toolu_01", "content": "Delivery fee calculated." }
```

No tool definition needs editing, because going async never changed it.